**`requires_action` can mask a stop**

`requires_action` on an idle event says that a call waits on you, but in a Claude Managed Agents (beta) session with async tools it can also conceal a stop that came first. For any stop other than the budget, no later idle event has the stop's own reason. Two more things hold in that case. A subagent's thread doesn't terminate, and the agent can continue after you answer the call or send a message.